Watching the address bar during a test, a QA engineer on a solar-installation quoting app files a bug: the page where installers agree to pay for Claude usage opens with just two query parameters, and the scope and customer ID are nowhere in the URL. This is the intended design of Linked billing in the Claude Platform OAuth beta. Before redirecting, the back end calls `POST https://auth.claude.com/v1/oauth/par`. This pushed authorization request exists to pass the approval's details from the back end instead of through the browser. The scope, the user profile ID, the redirect URI and the rest travel in that server call. The response holds a `request_uri`, so the browser's URL needs only that and the client ID. In Python:

```python
query = {"client_id": CLIENT_ID, "request_uri": response.json()["request_uri"]}
```

The `request_uri` works once and lasts 10 minutes.